**The Claude Desktop migration leaves Claude (third-party) data intact**

The Claude Desktop migration from a cloud provider to Claude Enterprise never changes or deletes the data of Claude (third-party), which is the name for the app as it runs on the cloud provider, such as Amazon Bedrock. The migration is also off until someone enables it: nothing migrates before the administrator turns it on. After it runs, the original data is still there as it was, including items that did not migrate.